Code-based cost estimation is the fallback method for profiling a Claude API application's spend. It means reading the code that builds each request and working out where tokens go. It applies when the Usage and Cost Analytics API reports are unavailable, either because there is no credential for them or because the traffic runs on a cloud platform they do not cover. The method stays useful when the reports are available, since the code exposes structural facts that no usage report can show.